The `authorization_code` grant is the step of Zoom's authorization code flow that exchanges the code for tokens. The zoom-oauth skill in the partner-built Zoom plugin (anthropics/knowledge-work-plugins) gives the request as follows:

```bash
POST https://zoom.us/oauth/token?grant_type=authorization_code&code={CODE}&redirect_uri={REDIRECT_URI}

Headers:
Authorization: Basic {Base64(ClientID:ClientSecret)}
```

Apps that use PKCE (Proof Key for Code Exchange) add a `code_verifier` parameter. The response contains an `access_token` with `expires_in` of 3600 and also a `refresh_token`.